No error and no charge result when a Claude API request carries reasoning that the newly selected model is unable to read. Take a history with thinking blocks from Claude Fable 5.1 sent to Claude Opus 5.5: the API drops those blocks for the request at hand, and Opus 5.5 answers with no access to their content. The drop is unbilled. This treatment of unusable blocks after a model switch is part of preserved thinking.